Amara, a new engineering manager, wants Claude to check code but has one team on GitHub, one on GitLab, and several developers who want feedback before opening anything. There are five ways to get a review, differing in trigger, location, and eligibility:

- **Code Review**: pull request activity or an `@claude review` comment; Anthropic infrastructure; Team or Enterprise organizations with GitHub repositories, once an Owner or Claude Ship admin turns it on.
- **`/code-review`**: run on your branch; your Claude Code session; any plan.
- **Ultrareview**: started from Claude Code; a cloud sandbox; requires claude.ai sign-in.
- **Claude in your own CI** (GitHub Actions or GitLab CI/CD): pipeline events; your runners; needs a Claude API key or cloud provider credentials.
- **Your own reviewer** (subagent or skill): invoked by you or Claude in a session; wherever you run Claude Code; anyone who writes one.

Her GitLab team fits the CI option.